Tracking how web content changes over time is possible in Claude through web monitoring, but it is not an account-free feature: the user has to sign in, and every scheduled run of a monitor is billed. This monitoring, together with the ability to search specialized sources, is part of the Parallel Search plugin listed in the Claude marketplace.